**Listing subagents versus reading their messages from a store**

Enumerating a session's subagents from external storage asks more of your adapter than reading one subagent's messages does. In the TypeScript Claude Agent SDK, a `SessionStore` with only the required `append` and `load` methods can still serve `getSubagentMessages({ sessionStore })`, because that function can fall back to the subagent's direct subpath. The same minimal adapter is not enough for `listSubagents({ sessionStore })`. The optional method that makes the difference is `listSubkeys`: mandatory for listing, and used for reading messages whenever it is defined.